**Extra Azure access that comes with keyless Foundry sign-in**

Users set up for keyless Microsoft Foundry sign-in in the Claude Office add-in gain more in Azure than the add-in needs. They can read agent threads and messages, read connection credentials, perform every other data action on the resource, and list its API keys. An API key grants full access to the resource. Claude for Microsoft 365 itself only sends requests to Claude deployments. The broader access comes from the role that keyless sign-in requires on the Foundry resource, Cognitive Services User, which an admin should review before granting it to users or groups.